Nadia edits a newspaper's website code and asked Claude, on an issue, to fix a broken date format. The work is done and a reply has appeared, but she finds nothing new in the list of pull requests.

This is the default behavior of the Claude Code GitHub Action (anthropics/claude-code-action): Claude doesn't create PRs. It pushes commits to a branch and provides a link to a pre-filled PR submission page. The action's FAQ gives two reasons. The repository's branch protection rules are still adhered to, and the user keeps final control over PR creation.

To get her pull request, Nadia follows the link that Claude provided, looks over the pre-filled page and submits it herself when she decides that the change is ready.